**Fields of a monitor entry in a Claude Code plugin**

A monitor entry, one item under `experimental.monitors` in a Claude Code plugin's `plugin.json`, is a strict object with three required fields and an optional `when`.

- `name` is an identifier that must be unique within the plugin.
- `command` is the shell command that Claude Code runs as a persistent background process in the session working directory. It can't reference `${user_config.*}`, the syntax for values saved through `userConfig`.
- `description` is a short summary that appears in the task panel and in notification summaries.